**Starting a Claude Code cloud session without GitHub**

You can get a local repository into Claude Code's cloud VM with no GitHub account connected, as long as Claude Code bundles the repository and uploads it for you. Outside that case, working in a GitHub repository from a cloud session calls for a connected account. A Claude subscription is needed either way. The exemption applies to sessions started from the Claude Code CLI with `--cloud`.